An online shop's Java service generates product descriptions with Claude and handles the text as it arrives, in the background. The codebase chains follow-up work onto futures everywhere. The team wants to mark each job as finished or failed in that same style, without writing an anonymous class.

The Anthropic Java SDK offers a future for the end of an asynchronous stream, as an alternative to implementing `AsyncStreamResponse.Handler`. Subscribe with a lambda for the chunks, call `onCompleteFuture()`, and attach `whenComplete`. A non-null `error` argument signals that the stream failed, while `null` means that all chunks have been delivered.

```java
client.async().messages().createStreaming(params)
    .subscribe(chunk -> {
        IO.println(chunk);
    })
    .onCompleteFuture()
    .whenComplete((unused, error) -> {
        if (error != null) {
            IO.println("Something went wrong!");
            throw new RuntimeException(error);
        } else {
            IO.println("No more chunks!");
        }
    });
```

The two branches are where the service records the job's status. `IO.println` assumes JDK 25; earlier versions use `System.out.println`.